The video-game-studio skill is included in the Video Game Studio plugin, which appears in the Claude marketplace. The skill's description gives its intended use: situations where someone wants a game made or wants an existing game improved, whether in 2D or in 3D. The same description says that the skill makes the game look finished.